**Measuring learner engagement with Claude Academy enrollment data**

How long a member studied, what they scored, their quiz attempts and how many lessons they have covered are not part of the Claude Academy enrollments that the Admin API returns. A timestamp can't fill that gap either. A member whose status remains `in_progress` can work through several lessons without those lessons moving the last-change time, which is why `updated_at` is unsuitable as a measure of activity.